The `demand-received` skill in Anthropic's claude-for-legal litigation-legal plugin triages inbound demand letters and can link one to a matter that already exists. For that path it tells Claude to make two changes. The first is to update the existing matter's `related_matters` in `_log.yaml`, the portfolio log of matters. The second is to append an event to that matter's `history.md`. The log is located here:

```
~/.claude/plugins/config/claude-for-legal/litigation-legal/matters/_log.yaml
```